The repair-planning agent at a bike-share operator has a collection of saved notes about faulty docking stations, and the developer has been pasting that text into the first message of every job.

That collection is a memory store, a beta feature of Claude Managed Agents that keeps text documents across sessions, and it can be handed to a session directly. It goes into the `resources` array as an entry with `"type": "memory_store"` and a `memory_store_id`, which is the store's `memstore_...` ID. Two more fields are optional: `access` (`read_write` by default, or `read_only`) and `instructions` (guidance for this session). In Python:

```python
session = client.beta.sessions.create(
    agent=agent.id,
    environment_id=environment.id,
    resources=[
        {"type": "memory_store", "memory_store_id": store.id, "access": "read_only"}
    ],
)
```

Attaching works only at creation. Code that sets beta headers explicitly uses `managed-agents-2026-04-01` for this session call.